`claudeCode.openSessionsInActiveGroup` is a setting of the Claude Code VS Code extension, added in version 2.1.335 (December 3, 2026). It controls where a session lands when you open it from the session list: the session opens in the active editor group instead of in a new one.